# Questions and Answers on the journal-entry-prep Skill

**What is it for?**
The skill belongs to the Finance & Accounting plugin in Anthropic's GitHub repository anthropics/knowledge-work-plugins. It helps prepare month-end close journal entries with proper debits, credits and supporting documentation. Its stated uses are accruals, prepaid amortization, fixed asset depreciation, payroll entries, revenue recognition and any manual journal entry. Its front matter carries the setting `user-invocable: false`.

**Which depreciation method does it call most common?**
Straight-line is the one it describes as most common for financial reporting, computed as cost minus salvage, divided by useful life. The other two are declining balance, an accelerated approach in which a fixed rate is applied to net book value, and units of production, which compares actual usage or output with the total expected.

**What checks go with a depreciation run?**
The skill advises working from the fixed asset register or schedule, confirming that new additions carry the right useful life and method, checking whether disposals or impairments require write-off, and keeping book and tax tracking consistent.

**How should accounts payable accrual estimates be managed?**
These accruals cover goods or services received but not invoiced at period end. The skill says to reverse them in the next period, preferably by auto-reversal, and to apply one estimation methodology consistently. It also says to record the basis (PO amount, contract terms, historical run-rate) and compare actuals with the accrual to refine later estimates.

**What framework applies to revenue?**
Contracts with customers follow the ASC 606 five-step framework. The skill lists identifying distinct performance obligations, determining the transaction price with variable consideration included, allocating it to those obligations, and recognizing revenue as or when they are satisfied. Contract-level detail should be maintained for audit support.